Permission or security errors with desktop extensions, the packaged local MCP servers in Claude Desktop, are handled differently by platform. On macOS, a user who receives security warnings checks System Preferences > Security & Privacy. On Windows and Linux, the user ensures that Claude Desktop has the permissions it needs to access the required directories. In enterprise environments, it is also necessary to verify that the organization's policies enable desktop extensions.